**Digest or note body: the input for each checkpoint signature type**

Whether a checkpoint signature is taken over a SHA-256 digest or over the note body (the bytes before the blank line, with the trailing newline) varies by key in the beta Access Transparency transparency log of the Compliance API. A FIPS 204 ML-DSA-65 signature over the note body, using an empty context string, comes from a key whose `algorithm` is `ml_dsa_65`. An ASN.1 DER ECDSA P-256 signature over the body's SHA-256 comes from a key whose `algorithm` is `ecdsa_p256_sha256`.